**A baseline to improve on**

Before revisions to a Claude prompt can be compared, there has to be a starting version to test and improve. A basic template with a slot for the input is enough. In Python, an f-string works, with `{question}` standing for the user's question:

```python
prompt = f"""
Please answer the user's question:

{question}
"""
```

Writing this baseline is step 1, "draft a prompt", of the five-step prompt evaluation workflow in Claude Academy's course "Claude with Google Cloud's Vertex AI".